**A conversation about one customer's request for its own EFS bucket**

Two engineers at a platform that serves customers with Claude were discussing a new account under Enterprise Frontier Safeguards (EFS).

"The customer asked whether they could hold the bucket," Noor said. "When is that the right setup?"

Tomas named two cases. "Use their bucket and key if they need safety data to stay in their cloud account, or if they need the ability to revoke their key. Which did they say?"

"The first one. What changes on our side?"

"Routing. Their traffic goes through a workspace that we link to them alone, and their bucket is attached to it, along with their key if they have one. Their team then reviews their Safety Cases."

Noor asked what a failure would look like. Tomas drew the contrast: if the platform's key or bucket fails, each customer whose traffic uses it is affected, while a failure of the customer's key or bucket usually touches just that customer.

"Then what's the argument for keeping the bucket ourselves?"

"Our prompts," Tomas said. "Their team can read the Safety Cases and the Transcripts, meaning the readable copies of prompts and responses, and those show part of our text. A customer who holds the bucket and sends requests might also infer what we add, even with no Safety Case. To keep our prompts from a customer, we hold the bucket."

Noor noted that the two goals pulled in opposite directions for this account. They agreed to settle the question before sending traffic, because the storage destination can't be deleted after a workspace uses the bucket.